GetYourGuide's listing in the Claude marketplace on claude.com says that users of the plugin can explore experiences across culture, food, adventure, nature and more. By the listing's account, the range runs from iconic landmarks to hidden local gems, and the two landmarks it names as examples are the Colosseum and the Eiffel Tower.